**Artifact improvements in Claude Code 2.1.271**

Artifacts gained better Markdown rendering and a higher watch limit in Claude Code 2.1.271. A Markdown file published as an artifact renders as a styled document page, with a title header, document typography and syntax-highlighted code. A session can also watch up to 10 published artifacts at once for republishes made elsewhere, whereas the earlier limit was 5.